**Identifiers in Zoom Team Chat: The JID**

An integration with Zoom Team Chat needs a way to refer to the participants it deals with. In Team Chat contexts that role belongs to JIDs, which identify both users and bots. This is how they are described in "JID Formats (Quick Guide)", a short reference in the team-chat skill of the Zoom plugin for Claude. The plugin is partner-built, is kept in the anthropics/knowledge-work-plugins repository on GitHub, and is meant for planning, building and debugging Zoom integrations. The guide itself sits at `partner-built/zoom-plugin/skills/team-chat/references/jid-formats.md`.

Its central advice is to treat a JID as an opaque identifier. An opaque identifier is a value that an application handles as one whole unit, without drawing meaning from the characters inside it. The application keeps the value and uses it to refer to a user or bot, and it makes no assumptions about how the value is put together.

Two further tips in the guide follow the same idea. The first concerns storage: a JID should be saved exactly as it was received, with no alteration on the way in. The second concerns parsing, meaning breaking the value into parts and interpreting them. The guide's wording is "Don’t parse structure unless Zoom explicitly documents the format you need." That advice carries a condition. Parsing is discouraged by default, and the exception applies only when Zoom has explicitly documented the particular format that the developer needs.